A ferry operator's booking assistant hands the Claude Python SDK its own network client with hand-tuned time limits, and the operations team watches outgoing calls through a tracing library. The developer is upgrading to v1.0 and wants both pieces to keep working.

Python SDK v1.0, released on August 20, 2026, moved its HTTP layer from `httpx` to the API-compatible fork `httpx2`. From that version, a custom `http_client`, `Timeout`, or transport object had to be built from `httpx2`. The SDK's `DefaultHttpxClient` helpers were unchanged, so code that relies on them needs no edit.

The tracing library is a separate matter. For tracing or mocking libraries that work by patching `httpx`, the fix was one call at application startup:

```python
import httpx2

httpx2.alias_httpx()
```

The developer rebuilds the client and timeout objects from `httpx2` and adds this call to the startup code.